Support for `compact_20260112`, `clear_tool_uses_20250919` and `clear_thinking_20251015` is reported entry by entry when a single Claude model is retrieved. In the example response from Get a Model (`GET /v1/models/{model_id}`, Claude Models API), each of the three has a separate `supported` flag, and a fourth flag beside them covers the group overall. The object that contains all four is `context_management`, nested under `capabilities`.

```json
"compact_20260112": {
  "supported": true
}
```